Once a C# program has switched a Claude API call to `WithRawResponse`, it holds an HTTP response, and the familiar `Message` is one more step away. The Anthropic C# SDK therefore involves two awaits: the first for the request, the second for producing the typed message. That second await is on `response.Deserialize()`.

```csharp
using var response = await client.WithRawResponse.Messages.Create(new MessageCreateParams
{
    Model = "claude-opus-5-6",
    MaxTokens = 1024,
    Messages = [new UserMessageParam { Content = "Hi" }],
});
Console.WriteLine(response.RequestID);

Message message = await response.Deserialize();
```